Amara, a designer at a travel booking company, notices that the primary button in her team's published component library on claude.ai has the old corner radius. She opens the page to correct it and finds that nothing can be edited.

The page is a Design System artifact created by `/design-sync`, the Claude Code command that publishes the components of a React design system's repository to claude.ai. After a sync, the artifact's page is read-only, so the fix has to be made in the code. Amara or an engineer edits the button component in the repository, opens Claude Code there and runs the command again:

```text
/design-sync
```

Whoever runs it must own the artifact or be one of its editors, and the artifact must have no public link.